**Who pays for a Claude Tag request**

If a request to Claude Tag is charged to your seat instead of the organization's service key, it was made in a session running on your own claude.ai account, which is a one-to-one DM with `@Claude`. If the organization is charged, Claude was acting with its own service accounts, as it does for a task in a Slack channel.